Roughly two months separated the concept from the first production release of a Claude-powered product at a workflow automation company that had already been shipping AI features since 2023. That timeline, reported in a Claude customer case study, covers only the first iteration; the architecture changed after launch. The company is n8n, and the product is its AI Workflow Builder.